**Q: Okay, I've read the file Claude asked to view. What exactly goes in the follow-up request? Just the file text?**

More than that. Your application executes the text editor tool's `view` command (the Claude API does not), and the next request carries the whole exchange: the original user message, Claude's assistant turn with its text and `tool_use` blocks, and a new `user` message holding the `tool_result`. Keep the same `tools` definition. In Python, with `prompt` and `file_contents` as your own strings:

```python
response = client.messages.create(
    model="claude-opus-5-6",
    max_tokens=1024,
    tools=[{"type": "text_editor_20250728", "name": "str_replace_based_edit_tool"}],
    messages=[
        {"role": "user", "content": prompt},
        {
            "role": "assistant",
            "content": [
                {"type": "text", "text": "Let me take a look at the file."},
                {
                    "type": "tool_use",
                    "id": "toolu_01AbCdEfGhIjKlMnOpQrStU",
                    "name": "str_replace_based_edit_tool",
                    "input": {"command": "view", "path": "primes.py"},
                },
            ],
        },
        {
            "role": "user",
            "content": [
                {
                    "type": "tool_result",
                    "tool_use_id": "toolu_01AbCdEfGhIjKlMnOpQrStU",
                    "content": file_contents,
                }
            ],
        },
    ],
)
```

`tool_use_id` repeats the `id` of the `tool_use` block.